To finish onboarding a film distributor, a subtitle-translation service needs the distributor's retained Claude prompts and responses written to a chosen S3 bucket with a chosen encryption key. The service runs on Amazon Bedrock, and its engineer has been following storage steps meant for Claude Platform.

This is storage for Enterprise Frontier Safeguards (EFS), which keeps retained data where the customer controls it. A platform on Amazon Bedrock sets it up through AWS in place of the Claude Platform procedure. Save the bucket and key on each end customer's Bedrock project, not on the account:

```bash
aws bedrock put-project-data-retention-storage \
  --project-identifier "$PROJECT_ID" \
  --model-provider anthropic \
  --storage-destination customer_managed \
  --storage-configuration "kmsKeyArn=arn:aws:kms:us-east-1:111122223333:key/1234abcd-12ab-34cd-56ef-1234567890ab,s3BucketArn=arn:aws:s3:::amzn-s3-demo-bucket,s3BucketOwner=111122223333" \
  --region us-east-1
```

The configuration takes the key's ARN, the bucket's ARN and the ID of the account that owns the bucket. A `ConflictException` means Anthropic's approval hasn't reached AWS yet; try again in a few minutes. AWS CLI 2.42.0 or later is required.